**When the server itself needs a model's answer**

Noah is building a support-desk server that must summarize long ticket threads. He hoped to avoid a model integration of his own by asking the connected application to generate each summary and hand it back.

In the Model Context Protocol (MCP), requesting completions through the client is what sampling offered. Sampling was deprecated as of protocol version `2026-07-28` and is scheduled for removal. New implementations should integrate directly with LLM provider APIs, and the protocol does not define a replacement for requesting completions through the client.

Noah therefore has no newer MCP method to switch to. When his server handles a `tools/call` for a summary, it sends the thread to an LLM provider's API itself and returns the text in the tool result. Elicitation doesn't fill the gap, because that feature requests information from the user.